Editors at a recipe website say the meal-planning assistant has sounded different since Tuesday. The on-call developer wants to line that complaint up against the dates on which its configuration was edited, but nobody wrote those dates down.

If the assistant is built on Claude Managed Agents (beta), the dates can be read from the agent's versions. An agent is the stored model, system prompt and tools, and an update that changes it creates a new version. In the Go SDK, every item yielded by `client.Beta.Agents.Versions.ListAutoPaging` has a `Version` number and an `UpdatedAt` timestamp:

```go
iter := client.Beta.Agents.Versions.ListAutoPaging(ctx, agent.ID, anthropic.BetaAgentVersionListParams{})
for iter.Next() {
    version := iter.Current()
    fmt.Printf("Version %d: %s\n", version.Version, version.UpdatedAt.Format(time.RFC3339))
}
if err := iter.Err(); err != nil {
    panic(err)
}
```

`version.UpdatedAt.Format(time.RFC3339)` turns the timestamp into a string, so each printed line pairs a version number with a time to compare against the editors' report.